The `material-contract-schedule` skill, in the corporate-legal plugin of anthropics/claude-for-legal, includes a consistency item in the cross-check it runs before delivery. The material contracts schedule has to be consistent with the purchase agreement's other reps, that is, its other representations. The skill's own example concerns liens: "a contract on Schedule 3.X that creates a lien should also be on the liens schedule." Schedule 3.X is the placeholder name it uses for the Material Contracts list.